The Claude Console is where you assign a bucket to each workspace under Enterprise Frontier Safeguards (EFS), Anthropic's beta Zero Data Retention offering that writes safety data to storage you own. On Claude Platform and Claude Platform on AWS, every workspace can point to a different bucket. Google Cloud Storage carries a caveat: Anthropic limits the number of buckets and workspaces, so talk to your Anthropic account team first.